**Archiving a container of agent memories from the shell (Claude API, beta)**

With an API key in `ANTHROPIC_API_KEY` and a store's ID in `MEMORY_STORE_ID`, a single shell command permanently archives a memory store on the Claude API. No payload is needed, since the URL identifies the store, so the POST is sent empty with `Content-Length: 0`. Verify the ID first, because archiving can't be reversed. The command below calls the Archive a Memory Store endpoint.

```bash
curl https://api.anthropic.com/v1/memory_stores/$MEMORY_STORE_ID/archive \
    -X POST \
    -H 'Content-Length: 0' \
    -H 'anthropic-version: 2026-10-21' \
    -H 'anthropic-beta: agent-memory-2026-07-22' \
    -H "Authorization: Bearer $ANTHROPIC_API_KEY"
```